# Self-test: retention in Anthropic's Compliance API

Try each question before reading its answer. ZDR stands for zero data retention.

**1. Do the Legacy ZDR and HIPAA arrangements set the retention of data that you reach through the Compliance API?**

No. That data sits outside both arrangements and has a retention model of its own, with different rules for different kinds of data.

**2. For how long does the Activity Feed keep its data?**

The Activity Feed in the Compliance API retains data for 6 years.

**3. A user deletes a claude.ai chat before the organization's retention period ends. Which wins?**

The deletion wins. Chats, files, and project content from claude.ai follow the organization's retention policy unless a user deletes them sooner. The policy itself is set in claude.ai, under **Organization settings** on the Data and privacy page.

**4. What is the default retention period for a transcript from Claude Tag?**

There is none. Transcripts from Claude Tag and from Cowork in the cloud are remote session transcripts, and that category has no default retention period.

**5. A local session runs on a user's machine with ZDR in effect. Will the Compliance API have its transcript?**

It will not, because local sessions for which ZDR is in effect are not captured.

**6. What changes for local sessions when the organization has HIPAA readiness enabled?**

The Compliance API then captures local sessions from Cowork and Claude Code only, and it stores those transcripts for 30 days.